To finish a reorganization quickly, a developer at a retail chain fires off twelve parallel requests that clear twelve teams' install rules for the same add-on. Most succeed, and a few come back with `503`.

This is expected behavior in the Claude Plugins API, which serves Claude Enterprise organizations only. Each call to Remove Plugin Installation Setting (`DELETE /v1/organizations/plugins/{plugin_id}/installation_settings/{target}`) counts as one of that Plugin's installation-setting writes, and all of those writes should be sent one at a time. When several arrive for the same Plugin at the same time, the server handles them one after another. It can answer some with `503` and the header `x-should-retry: true` instead of applying them.

The fix is a sequential loop per Plugin that also covers any other installation-setting writes to it. A removal answered that way should be resent after a second or two.